**Q: I saw that a new Claude Code release has a security fix. Our Claude apps gateway picks that up on its own, right?**

It doesn't. You pin the Claude apps gateway's version in your own container image, so the deployment stays on that version until you change it. Fixes in new Claude Code releases, security fixes included, reach your gateway only when you update the pin and redeploy. The gateway host holds the upstream credential for your model provider, so put the gateway on the same patching cadence you use for other services that hold production credentials. Replicas are stateless, so the rolling restart for the upgrade loses no gateway state.